Rebooting a desk phone through a Zoom API falls in the same permission group as adding, updating or deleting a device and assigning or unassigning an entity to one. Provision templates belong there too, through "Add a provision template", "Update a provision template" and "Delete a provision template", as does deleting a firmware update rule. The classic scopes reference of the Zoom plugin for Claude, in anthropics/knowledge-work-plugins, names that permission as the classic OAuth scope `phone:write:admin`.